**What are the company-related tools in Crustdata's Claude plugin called?**

Company tools in the Crustdata plugin for Claude, a prospecting and recruiting plugin listed in the Claude marketplace, include these eight:

```
crustdata_company_search_db_v2
crustdata_company_search_v2
crustdata_company_search_semantic
crustdata_company_search_by_technology
crustdata_company_enrich_v2
crustdata_company_identify_v2
crustdata_company_technographics
crustdata_employee_reviews
```

Four of them begin with `crustdata_company_search_`, and `crustdata_company_search_db_v2` and `crustdata_company_search_v2` are two separate tools despite their similar names. The odd one out is `crustdata_employee_reviews`, the only name in this group without the `crustdata_company_` prefix.